Organization users and organization developers on Claude Platform get no automatic workspace membership. Each workspace, meaning each separately managed slice of the organization's API usage, needs them added manually. Four workspace roles are available to them at that point: Workspace Admin, Workspace Developer, Workspace Limited Developer and Workspace User. Workspace Billing is not on the list, since it cannot be manually assigned and is inherited only from the organization `billing` role.